Giving a generative art parameter a slider takes three elements: a label naming it, a range input that passes its value to `updateParam` on input, and a span that displays the value.

```html
<div class="control-group">
    <label>Parameter Name</label>
    <input type="range" id="param" min="..." max="..." step="..." value="..." oninput="updateParam('param', this.value)">
    <span class="value-display" id="param-value">...</span>
</div>
```

The `id`, `min`, `max`, `step` and `value` attributes are filled in for the parameter at hand, and the wrapper is repeated once per parameter. That wrapper, `<div class="control-group">`, is the pattern for the sidebar's Parameters section in the algorithmic-art skill in Anthropic's anthropics/skills GitHub repository.